**Q: Claude pulled revenue figures from our connected tool into a Claude Doc last week. I assumed they'd refresh on their own, but they look stale. Is something broken?**

Nothing is broken. A Claude Doc shows the numbers as they were when Claude pulled them, and you have to ask Claude again to get the latest.

For numbers that stay current, ask for a different kind of artifact: a dashboard or a custom artifact that reads from your connected tools. Try "Build a dashboard of this quarter's revenue by region from [the tool]," with your tool's name filled in. Claude Data for dashboards, and connecting an artifact to your tools, require a paid plan (Pro, Max, Ultra, Team or Enterprise).